An events coordinator wants some people marked as speakers for a sponsoring company rather than linked to it in the ordinary way. HubSpot handles this with custom association labels, and the HubSpot plugin's API reference in anthropics/claude-tag-plugins explains how they differ from built-in types.

When two records are associated through the v4 API, the body carries an `associationCategory`. Its value is `HUBSPOT_DEFINED` for built-in association types and `USER_DEFINED` for custom labels, so the coordinator's speaker label goes in with `USER_DEFINED`.

The label itself is managed on one path, with the HTTP method deciding the action:

```
POST   /crm/v4/associations/{from}/{to}/labels   (create)
PUT    /crm/v4/associations/{from}/{to}/labels   (rename)
DELETE /crm/v4/associations/{from}/{to}/labels   (delete)
```

A `GET` on the same path shows the type IDs and labels that exist between the two object types.